The Members page, found under Organization settings > Members at claude.ai/admin-settings/members, shows which seat types a Claude Enterprise organization has. When the seats listed there are labeled "Standard" and "Premium", the organization is on an older seat-based Enterprise plan, meaning one with per-seat usage limits rather than the current usage-based billing.